**Checklist for the last three steps of a Claude connector submission**

The Connectors Directory developer portal (claude.ai/directory/manage) has ten steps. By the time these checks matter, seven are done: Connection, Tools, Listing, Use cases, Company, Authentication and Data handling. Test & launch, Compliance, and Review and submit remain.

**Step 8, Test & launch**
- [ ] Every tool on the MCP server has been run by you, through MCP Inspector or as a custom connector in Claude. The step asks you to confirm this.
- [ ] No credentials have been put in the portal. Test access is requested by a reviewer over email if the listing goes to Verified review.

**Step 9, Compliance**

All seven acknowledgments are mandatory:
- [ ] Directory guidelines
- [ ] First-party API usage
- [ ] Financial transactions
- [ ] AI media generation
- [ ] Prompt injection
- [ ] Conversation data collection
- [ ] Public documentation

**Step 10, Review and submit**
- [ ] You have read through everything you entered, which this step shows for a final check.
- [ ] You have looked at any quality warnings. Very short answers are one trigger, and the review team receives the warnings alongside your submission.

A warning about a thin answer can be dealt with on the spot. Progress is saved automatically in your browser as you move between steps, so during the same browser session you can return to Use cases or Listing, expand the answer, and come back to the final step with your other work intact.